**Design Note: A Chief of Staff Agent for Two Audiences with a Review Step**

**Context.** A Python agent built on the Claude Agent SDK, modeled on the Claude Cookbook's chief of staff agent, serves both executives and technical staff. Some requests are complex enough to need approval before the agent acts.

**Decision 1: one agent, two output styles.** Output styles are markdown definitions of how the agent writes for an audience. The client selects one through a JSON string in `settings`:

```python
from claude_agent_sdk import ClaudeAgentOptions, ClaudeSDKClient

MODEL = "claude-opus-5-5"

options = ClaudeAgentOptions(
    model=MODEL,
    cwd="chief_of_staff_agent",
    settings='{"outputStyle": "executive"}',
    setting_sources=["project"],
)
```

These options go to `ClaudeSDKClient(options=options)`. Readers who want detailed, implementation-focused answers get `'{"outputStyle": "technical"}'`, and every other option stays the same.

**Decision 2: always include `setting_sources=["project"]`.** The cookbook notebook of September 12, 2025 reported that without `"project"` in `setting_sources` the SDK did not load settings kept on the filesystem, and that this held for all of them, output styles and slash commands included. Every client in this design therefore carries the option.

**Decision 3: plan complex requests first.** Plan mode, in which the agent drafts steps without performing them, handles the complex requests. The reasons are fewer errors, the chance to review, better coordination, and a thread for the agent to follow when it later executes.

**Decision 4: keep the plans.** A plan is a useful artifact for review and decision-making, so each one is captured and saved as a persistent markdown file. Stakeholders read that file and approve execution afterward.